**Time limits on Claude Code background commands**

The background command time limit in Claude Code depends on the kind of session. It applies to sessions that run unattended, such as a `-p` run or a cloud session, where Claude Code stops a background command once the limit is reached. It does not apply to a local session that you work in yourself from a terminal, the desktop app, or the VS Code extension. In those local sessions, background commands have no time limit.